The `thinking` argument of `client.messages.count_tokens` (Anthropic Python SDK) lets a count cover a request that uses thinking. An earlier assistant turn goes in as a content list with a `thinking` block, holding `thinking` and `signature` fields, and a `text` block. This Claude Opus 5.6 example prints `{ "input_tokens": 88 }`:

```python
import anthropic

client = anthropic.Anthropic()

response = client.messages.count_tokens(
    model="claude-opus-5-6",
    thinking={"type": "adaptive"},
    messages=[
        {
            "role": "user",
            "content": "Are there an infinite number of prime numbers such that n mod 4 == 3?",
        },
        {
            "role": "assistant",
            "content": [
                {
                    "type": "thinking",
                    "thinking": "This is a nice number theory question. Let's think about it step by step...",
                    "signature": "EuYBCkQYAiJAgCs1le6/Pol5Z4/JMomVOouGrWdhYNsH3ukzUECbB6iWrSQtsQuRHJID6lWV...",
                },
                {
                    "type": "text",
                    "text": "Yes, there are infinitely many prime numbers p such that p mod 4 = 3...",
                },
            ],
        },
        {"role": "user", "content": "Can you write a formal proof?"},
    ],
)

print(response.json())
```